**Q: For Claude Cowork, can we start with one organization and restructure later if our business units need to be separated?**

Don't count on restructuring easily. The org architecture shapes every later step of an enterprise Claude Cowork setup and is challenging to change afterward, so decide during planning, before touching an admin console. There are three options:

- A single org with role-based access controls (RBAC) and groups
- Parent-child
- Multiple parents

Base the choice on two questions: how many identity providers you have, and how much data isolation you need. Settle the separation your business units require now and pick the architecture accordingly.